**Locating broken JSON and seeing findings sooner in Claude Code**

Line and column numbers were added to Claude Code's broken-JSON error on November 16, 2026, in version 2.1.326, which made the fault easier to locate. The files covered were settings files and `.mcp.json`. That release also ended a silent wait for one command's complete report by showing findings during the run, and the command in question was `/doctor`.